Alerting sentry and Data quality monitor are two agent ideas in the Agent SDK workshop (anthropics/agent-sdk-workshop) that cannot be built from the existing tool library alone. Each is missing one capability. Alerting sentry needs a `send_notification` tool, for Slack or PagerDuty. Data quality monitor needs a `run_query` tool that runs SQL against your warehouse. In both cases the tool has to be added first.